Priya manages the office of a landscaping firm and pays for a Claude subscription. She wants help cleaning up her Google Drive but has put it off, expecting to need API keys or a connection that only a developer could configure.

No such setup is needed with Claude in Chrome, a browser extension that is available to all paid subscribers. It works with her existing Google Drive login, so there are no API keys to create and no integrations to set up. The steps are short: install the extension, open Google Drive in Chrome, and make sure she is logged in before starting. That last step is required, because Claude relies on her own login to reach the files. Once she is signed in, she can describe the cleanup she wants and let Claude begin.